To subscribe a particular event subscription in the Zoom Marketplace API, or to delete one, the request has to carry that subscription's ID in its path. Subscribing uses PATCH and has the operation ID `subscribeEventSubscription`. Deleting uses DELETE and has the operation ID `deleteEventSubscription`. In `marketplace-apps.md`, the Marketplace inventory of the Zoom plugin for Claude, both operations share the path template `/marketplace/app/event_subscription/{eventSubscriptionId}`.